**Setting the attribution header to `0` does not hide the value from a Claude apps gateway**

When `CLAUDE_CODE_ATTRIBUTION_HEADER` is `0`, a local Claude Code session that uses the Anthropic API directly doesn't send its claude.ai Project. A session routed through a Claude apps gateway is an exception: the attribution value still reaches the gateway, which strips it out before passing the request on. In such a session Claude Code does not check whether the value is a Project ID. The value in question comes from the `attributionProject` setting.